At a tutoring company, an engineer's bot joins online lessons without trouble but is refused every time it tries to capture the audio. Some lessons are hosted by the company and others by the tutors, so she wants to know every way the bot could be allowed to record.

According to the Zoom plugin's `meeting-sdk/linux` skill, a bot built on the Zoom Meeting SDK for Linux can get raw recording permission in four ways:

1. The bot is host or co-host of the meeting.
2. The host grants it recording permission.
3. The bot uses the `recording_token` parameter, obtained through the Zoom REST API operation `meetingLocalRecordingJoinToken`.
4. The bot joins with `app_privilege_token`, which carries an OBF token.

The fourth option is set on the join parameters:

```cpp
auto& params = join_param.param.withoutloginuserJoin;
params.app_privilege_token = obf_token.c_str();
```

Permission is needed because this SDK only exposes raw audio and video after `StartRawRecording()` is called.